"Together Computer, Inc.", "Character Technologies, Inc." and "Runway AI, Inc." are the legal entity names behind the brands Together AI, Character.ai and Runway ML. They illustrate the cases where a brand name does not work as an S&P Global identifier and the legal name should be tried, often following the pattern "[Brand] AI" to "[Legal Name], Inc." Brand names do usually work. The examples come from funding-digest, a skill in the S&P Global plugin of anthropics/financial-services, which points to an alias table of known mismatches in `references/sector-seeds.md`.